An IT operations lead is tired of staff hopping between chat, CRM, project boards and shared drives to answer one question. He wonders whether any company has put a single assistant in front of all of them, and how many systems that involved.

Cyera, a cybersecurity company of roughly 1,500 employees, did this with Claude Cowork. According to Anthropic's case study, Cyera connected 40 tools, among them Slack, Salesforce, Asana, Google Drive and Notion, making one agent the front door to company systems. Cyera also built its own MCP servers, connecting them to Cowork alongside those tools. The case study gives two counts for these: its summary lists seven homegrown MCP servers, while a Cyera executive quoted in the same study says "we have built four or five homegrown MCP servers."